**`/teleport`, `/remote-env` and `/plan` in Claude Code**

`/teleport` and `/remote-env` are slash commands that Claude Code 2.1.0 added for claude.ai subscribers, allowing them to resume and configure remote sessions. `/plan` is a command shortcut from the same release that enables plan mode directly from the prompt.

```
/teleport
/remote-env
/plan
```